A single restriction or ban can reach many of a business's customers at the same time when it offers them Enterprise Frontier Safeguards (EFS). If ten end customers are covered by the same profile and that profile is restricted or banned, all ten are affected. This is the consequence of serving end customers under a shared user profile, which non-promptable offerings on Claude Platform are allowed to use.